**Pairing session notes: porting a slow export tool from the Messages API**

Priya had written a report exporter against the Messages API's async tools and was starting a new client for Claude Managed Agents. Tom reviewed her plan.

**Priya's first draft** carried over the old logic: her code would tell the model that an export was still running, then deliver the result later. Tom pointed out that this describes the Messages API feature, which shares a name with the Managed Agents feature but is a different thing. In Claude Managed Agents the server is the one that informs the model about an unfinished call, and a call receives at most one result. She removed the "still running" step.

**Whether to enable the feature.** Without async tools, a Managed Agents agent would sit still for the whole export and could not respond to the user in the meantime. With them it can draft the cover note and answer messages while the export proceeds. Tom noted the price: possibly more runtime and more tokens. They accepted it and agreed to tell the user that async tools are on.

**Which client.** Priya's client is new, so it is built for async tools from the start. The team's older Managed Agents chat client stays as it is, with the feature off, since async tools change how a client must answer calls. Anyone who wants to convert it begins with "Update an existing client" in the async tools docs.

**Versions.** Priya's Python SDK was too old to have the field, so she installed the latest version and did the same for the `ant` CLI. The session tool runner serves her calls, so it was updated first, as `EnvironmentWorker` would have been.

```python
session = client.beta.sessions.create(
    agent=AGENT_ID,
    environment_id=ENVIRONMENT_ID,
    async_tools={"type": "enabled"},
)
```